Getting Claude to work autonomously on managed infrastructure follows a five-step sequence. A developer first defines an agent, next configures an environment for it to run in, and then launches a session referencing both. The application sends events and streams the responses, and finally it can steer the running agent or interrupt it. This is the workflow of Claude Managed Agents, a beta product, and the nouns in it (agent, environment, session, events) are its four core concepts.